**I rebuild Claude's thinking blocks from stream events and save them. Is the thinking text all I need to hold on to?**

You also need the signature. In a Claude Messages API stream, the final delta of every `thinking` block is a `signature_delta`, and the `signature` value it carries must be kept together with that block.

This applies to both values of the thinking `display` option. Under `"summarized"` the block may have summary text before the signature. Under `"omitted"` the `thinking` strings are all empty, yet the `signature_delta` still closes the block. Store the signature in both cases. It matters when you continue a conversation during tool use, because `thinking` blocks have to be sent back exactly as they came.